**I run leasing for a few buildings and I'm curious about hooking Yardi Deal Manager up to Claude. Am I right that I could ask about empty space and tenants too, and not only the deals themselves?**

Yes, that is right. The Yardi Deal Manager plugin for Claude covers five subjects that you can ask about: deals, tenants, properties, vacancies and CRM records. A question about which space is vacant falls within that scope, and so does a question about a particular tenant or a property. The plugin's listing in the Claude marketplace says that users who ask such questions "get clear answers instantly." That wording on speed and clarity is the listing's own claim about the plugin.